**Choosing a configuration needs three numbers**

A higher pass rate does not settle a choice between configurations of a Claude application, since the real decision weighs quality against spend and speed. An eval supports that decision when each variant's cost and latency appear next to its quality score, stated as absolute figures before anything else, and when those figures measure the model rather than the harness around it. These requirements belong to what is called metrics hygiene.